**Q: I inherited a Claude Desktop on third-party (3P) rollout. A device shows the claude.ai sign-in screen, and the previous admin swears the config was written, but I can't find it in the managed settings. Could we both be right?**

Yes. A configuration can be written to the local config file or to the managed location, and looking in the wrong one is a common cause when Claude Desktop on 3P shows the standard claude.ai sign-in screen. The previous admin may have written the settings to the local config file while you are checking the managed location. The reverse happens too: the settings are in the managed location and someone inspects the local file. Look in both places to find out where the configuration was actually written.